**What a behavior change needs to pass C# SDK review**

To avoid an Important finding, a behavior change in the Anthropic SDK for C# comes with a test that fails before the change and passes after it, and it stops applying when the pull request's feature is switched off. A fix to duplicated logic cannot stop at a single copy, since repairing only one of them is flagged as well. Reviewers take these three checks from the `REVIEW.md` file in the GitHub repository anthropics/anthropic-sdk-csharp.